While upgrading the dialogue tool for a narrative video game, a developer decides to move from an earlier Claude version to Claude Mythos 5.2. He scans Anthropic's list of upgrade instructions for an entry devoted to that model alone, finds none, and starts drafting his own checklist.

The document he wants exists under a shared title. Among the Claude Platform migration guides, which explain moving to the latest Claude models from previous versions, Claude Fable 5.2 and Claude Mythos 5.2 are covered together. The combined document is the "Claude Fable 5.2 and Claude Mythos 5.2 migration guide", and he should open it whichever of those two models is his target.

The other models are handled separately. Claude Opus 5.6, Claude Sonnet 5.6 and Claude Haiku 5.5 each have a migration guide of their own, so a teammate moving the studio's bug-report summarizer to Claude Opus 5.6 reads a different document.